**How many requests does it take to get a Claude Managed Agents session working on a task? I'd like to cut round trips in my job runner.**

One is enough, although the standard lifecycle uses two. By default, a session in Claude Managed Agents (beta) goes through two steps: you create the session, and then you send it a user event, such as a `user.message`, which starts the work. To merge the steps, pass `initial_events` on the create request. That field is an array of events delivered to the session at creation, so a single call both creates the session and starts the task. The Java and PHP SDKs name the field `initialEvents`, and the C# and Go SDKs name it `InitialEvents`.